**Keeping a Sonnet 5.5 advisor while upgrading the main model**

*Today `claude-opus-4-8` does the work and `claude-sonnet-5-5` advises. We're considering Sonnet 5.6 or Opus 5 for the work. Can the advisor stay?*

Not with either of them. In the Claude API advisor tool (beta), `claude-sonnet-5-5` is a valid advisor for these executors (the request's top-level `model`): `claude-haiku-4-5`, `claude-sonnet-4-6`, `claude-sonnet-5`, `claude-haiku-5-5`, `claude-opus-4-6`, `claude-opus-4-7`, `claude-opus-4-8` and `claude-sonnet-5-5` itself.

It is invalid for `claude-sonnet-5-6`, `claude-opus-5-6`, `claude-opus-5-5`, `claude-opus-5` and all Fable and Mythos executors, and such a request returns `400 invalid_request_error`. Both upgrades that you mention therefore need a new `model` in the tool definition. `claude-opus-5-5` is accepted by both `claude-sonnet-5-6` and `claude-opus-5`.